**Q: I script Claude Code with `claude -p --continue`. Does the run inherit the permission mode from my earlier interactive session?**

Generally it doesn't. A non-interactive resume, either `claude -p --resume` or `claude -p --continue`, starts in the permission mode that a fresh `claude -p` run would start in, no matter which mode the session ended in.

Plan mode is the single exception. On Claude Code v2.1.246 or later, a session that ended in plan mode resumes in it when you pass `--permission-prompt-tool` without `--permission-prompts none`; you omit `--permission-mode`, `--dangerously-skip-permissions` and `--fork-session`; `permissions.denyInsteadOfPrompting` is off; the run isn't started through channels; and no deny rule removes the `ExitPlanMode` tool.